**Can I pull only the banned and restricted user profiles from the Claude API rather than filtering them on my side?**

Yes. `GET /v1/user_profiles` accepts an `enforcement_status[]` query parameter that returns only the profiles whose `enforcement_status` field matches. The four allowed values are `unrestricted`, `pending`, `restricted` and `banned`. To match any of several, include the parameter once per value, so your query string would be:

```
enforcement_status[]=banned&enforcement_status[]=restricted
```

Check your beta headers first: under `user-profiles-2026-09-04` and earlier beta headers, the parameter is rejected with `invalid_request_error`. Also note that a filtered page can be short or empty while more results remain, so keep paging until `next_page` is null.